**Run, confirm or stay silent: custom tool calls in a Rust Managed Agents loop**

Executing every custom tool request on arrival is wrong in Claude Managed Agents (beta). Immediate execution suits only a call whose permission is `Allow`, and its `String` output goes back through `user_custom_tool_result(&call.id, output)`. With `Ask`, the client replies with a confirmation and holds an allowed call until the server's echo arrives. A call marked `Deny` gets its answer from the server, so the client stays quiet. These branches read `evaluated_permission` on the `AgentCustomToolUse` event.

```rust
// Permission = BetaManagedAgentsAgentEvaluatedPermission
match &call.evaluated_permission {
    Some(Permission::Allow) => { /* run now, send user_custom_tool_result */ }
    Some(Permission::Ask) => { /* send user_tool_confirmation, run after the echo */ }
    Some(Permission::Deny) => {}
    _ => { /* missing or unknown: do not run */ }
}
```